Getting a pull request (PR) to the point where it is ready to merge can involve three jobs: finding issues, pushing fixes and approving under team policy. Anthropic assigns the first to Code Review, the second to PR Steward (beta) and the third to Claude Approvals (beta), as its December 17, 2026 article "The path to an AI-native SDLC" illustrates. The product that contains these three components is Claude Ship.